Bigin by Zoho CRM, a connector in the Claude marketplace for sales and customer management in small businesses, exposes four tools. Its listing names them as follows:

- `ZohoMCP_executeTool`
- `ZohoMCP_getFeatures`
- `ZohoMCP_getSchema`
- `ZohoMCP_listTools`

Every one of the connector's tool names begins with the prefix `ZohoMCP_`.